Tomás, a freelance web designer, opens Claude Code after some weeks away. He expects to be told that his sign-in has lapsed, as has happened before, but the screen says "Your account is on hold". He wonders whether this is simply new wording for the old problem.

They are two different Claude Code errors. Claude Code tries to renew a saved claude.ai login, and when the OAuth service rejects the stored refresh token (the credential used for renewal), the usual message is `Login expired · Please run /login`. When the renewal fails because the account itself is suspended, Claude Code shows "Your account is on hold" instead of `Login expired`.

For Tomás, the wording identifies the cause. The renewal failed because his account is suspended, so the error he needs to look into is "Your account is on hold".